### Third-party providers and Claude Code cloud sessions

A Claude Code setup that points at a third-party provider can't send to a cloud session with `claude --cloud <session-id>`. Getting it to work takes two steps: drop the provider's configuration (unsetting `CLAUDE_CODE_USE_BEDROCK` is one example) and authenticate with an Anthropic account by running `claude auth login`. You can recognize this problem by an error that names your provider the way your configuration labels it, such as `Google Vertex AI` or `Amazon Bedrock`, following the pattern `Cloud sessions aren't available with <provider>.`